**Admin API in the `ant` CLI and seven SDKs**

The Admin API for Claude organizations became available on August 26, 2026 in the `ant` CLI and in the Python, TypeScript, C#, Go, Java, PHP, and Ruby SDKs, where it sat under `client.beta.organization`. The CLI and SDKs read credentials from environment variables. An Admin API key came from `ANTHROPIC_API_KEY`, and an `org:admin` OAuth token came from `ANTHROPIC_AUTH_TOKEN`.